Microsoft Foundry requests to Claude carry the deployment name. By default a deployment uses the Claude API model ID, or the alias if the model has one. A default deployment of Claude Sonnet 5.6 is therefore named `claude-sonnet-5-6`, and that name is what the request sends.